`prefix_mismatch_behavior`, when omitted, gives no dependable result on Claude models other than Claude Opus 5.6, Claude Sonnet 5.6, Claude Fable 5.2, Claude Mythos 5.2 and Claude Mythos 5.1. Outside those five, a request might or might not get the 400 that preserved thinking returns for an edited history. A single response says nothing about later ones, including requests moved to a new organization or cloud account. Bedrock and Vertex have a date rule: there the 400 applies to accounts and projects that first used Claude on or after August 31, 2026.